Anthropic managed and Google managed are the two versions of Claude Models on Google Cloud, and they store user profiles in different places. With the Anthropic managed version, your organization on that platform holds them. With the Google managed version, you create them in an organization on the Claude API, or alternatively on Claude Platform on AWS, and link every Google Cloud project that sends user profile IDs to that organization.